**Q: I pulled a Safety Case with our admin key, expecting to see what the user typed and what Claude said back. The text isn't in there. Is my response truncated?**

Nothing is missing. In the Safety Cases API (in beta, part of the Compliance API), neither a Safety Case nor a Safety Notice ever contains a message's prompt or response. The `read:compliance_review_cases` scope on your Console Admin API key lets you list and read those two kinds of record, so you won't find message text in what it returns.

Reading a flagged message is a separate step. On Claude Platform, you get an access token for that. Plan your tooling around both credentials: the Console Admin API key for listing, reading, and responding to cases, and an access token for reading flagged messages.